**claude.ai connectors limited by an organization**

claude.ai connectors that an organization limits changed behavior in Claude Code 2.1.341, released December 9, 2026. Within such a connector, any tool that has no setting of its own began asking before every use. The change was stated for connectors under an organization's limits, and only for the tools in them that lack their own setting.